A brewery's inventory agent emits three kinds of tool requests, and the developer's dispatcher throws "unknown tool" on most of them because it tries to execute them all.

In the TypeScript reference loop for Claude Managed Agents (beta), the client executes only `agent.custom_tool_use` calls, and only when their state is `allow`. For `agent.tool_use` and `agent.mcp_tool_use` calls, its one job is answering an `ask`.

```typescript
function nextStep(call: ToolCall) {
  const state = states.get(call.id) ?? call.evaluated_permission;
  if (state === "ask") return confirm;
  if (call.type !== "agent.custom_tool_use" || state === "deny" || state === "closed") return;
  if (state === "allow") return run;
  return () => Promise.reject(new Error(`Not running ${call.id}: its permission is ${state}`));
}
```

`confirm` asks the user for approval, `run` executes the tool, and `states` holds each call's confirmation result or `"closed"`. The last line fails safe: a custom call with any other permission value is rejected, and the process exits with code 1. The loop needs `@anthropic-ai/sdk` 1.19.0 or later.